**The provider issued a new key**

When a third-party service hands you a replacement API key, the credential in your Claude Managed Agents (beta) vault can stay where it is. There is no need to archive it, because secret values accept in-place changes. The same goes for its label, `display_name`, and, on environment-variable credentials only, for `injection_location`, the setting for which parts of an outbound request receive the secret. The operation to use is a credential update.